An event from August 2026 falls on different sides of the line for different Claude models. It comes after June 2026, the date through which Claude Fable 5.2 and Claude Haiku 5.5 have their most extensive and reliable knowledge. It comes before October 2026, the matching date for Claude Opus 5.6 and Claude Sonnet 5.6. That per-model date is called the reliable knowledge cutoff. For Claude Sonnet 5.6, a second date, the training data cutoff, is October 2026 as well.